**Briefing: Autosheet's Maker, Users and Tools**

*The product.* The Claude marketplace lists Autosheet under the line "Agent for Google Sheets work". With the plugin, Claude can run a specialized spreadsheet agent directly inside Google Sheets.

*The developer.* Autosheet comes from Talarian, the team that is also behind GPT for Sheets – Autosheet. The listing credits GPT for Sheets – Autosheet with 7M+ installs, a count that refers to the Google Workspace Marketplace. Free trial credits come with new Autosheet accounts.

*The users.* By the listing's account, teams turn to Autosheet wherever their work lives in a spreadsheet. Its named examples are accounting, finance, HR, inventory and education, and it indicates that other fields use the plugin too.

*The tools.* A tool is a named operation that a plugin makes available to Claude. Autosheet provides six, and every name begins with `autosheet_`. Four of the names refer to the agent:

- `autosheet_start_agent_google_sheets_spreadsheet`
- `autosheet_follow_up_agent`
- `autosheet_get_agent`
- `autosheet_stop_agent`

The remaining two refer to the account and to copying a tab from one spreadsheet to another:

- `autosheet_get_account`
- `autosheet_copy_tab_from_one_spreadsheet_to_another`